Shipping new features almost every other day is the pace that Anthropic's customer story credits to Ramp, a company it also calls engineering-first. The products behind that pace are in spend management: businesses use them to set restrictions at the merchant level, to automate approval workflows and to streamline how expenses are processed. Together these offerings belong to Ramp's financial operations platform.